**Q: What does the setup container actually write for a Docker Compose MCP tunnel in Claude Enterprise, and do I always need a token to run it?**

The setup component writes two things to `data/`: its certificate authority (CA) and the proxy's server certificate. If it finds a CA already there, it keeps that CA, which is why you should hold on to `data/` when rerunning it.

A token isn't always required. When setup needs none, as with your own CA, run only this from the deployment directory on the first host:

```bash
docker compose run --rm -T setup
```

If setup does need a token, or you received a new setup token, use the form of the command that prompts for the token and passes it as `API_TOKEN`.